An approved AWS account can still be carrying customers who don't qualify for zero data retention (ZDR). When Anthropic approves an account for ZDR on Amazon Bedrock, the decision is about the account alone, not about the end customers (your company's customers) whose Claude requests pass through it. Sorting them is your company's job before the opt-in: obtain the list of eligible ones, mark every one on it, and route the rest elsewhere. In the setup sequence, that job is the step named **Check and mark your end customers**.